A support engineer receives a ticket with four unlabeled identifiers pasted from a lookup of one of her company's Claude environments. To repeat the lookup, she has to work out which of the four is the environment's own ID.

The example response of the Claude API's Get Workspace endpoint (beta) shows how these values differ in form:

```json
{
  "id": "wrkspc_01AbCdEfGhJkLmNpQrStUvWx",
  "compartment_id": "f8a7b6c5-4d3e-4f1a-8b9c-0d1e2f3a4b5c",
  "external_key_id": "ekey_01SDCCSbTxrXDpWc1phhtcfK",
  "user_profile_id": "uprof_01SDCCSbTxrXDpWc1phhtcfK"
}
```

In that example, the Workspace `id` starts with `wrkspc_`, `external_key_id` starts with `ekey_`, and `user_profile_id` starts with `uprof_`. The `compartment_id` has no such prefix and is a UUID, a hyphenated hexadecimal identifier. Going by these patterns, she picks the `wrkspc_` value and uses it as `workspace_id` in `GET /v1/organizations/workspaces/{workspace_id}`.